**Code review: header only on the first call**

*Reviewing a script for the Claude Enterprise Analytics API. The author sets `anthropic-version` on the opening request and skips it for follow-up pages and for the engagement endpoints. Should I flag that?*

Yes, flag it. The `anthropic-version` header, which names the API version that a request targets, belongs on every request to the Claude Enterprise Analytics API. That includes each follow-up page of a paginated report, and it holds equally for engagement and adoption endpoints and for cost and usage endpoints. A simple fix is to set the header once as a default on the HTTP client. Pick its value from the available versions on Anthropic's API versions page.